Orchestration mode, a session-level switch that makes parallel subagent fan-out the model's default, is not a parameter of the Claude API. A developer assembles it from three documented pieces. The first is an effort level for the requests, such as `xhigh`. The second is a mode reminder, delivered as a mid-conversation system message on models and platforms that support those messages. The third is standing consent, written into the description of the orchestration tool.